Calling `wait` is how Claude hands a pause over to the application when async tools are in use on the Claude Messages API. Async tools let the application answer a slow custom tool call with `status: "running"` and deliver the outcome later. The application leaves Claude's `wait` call unanswered until the slow tool's result is ready, and only then sends the next request. The delay happens entirely in the application's own code, and no request to the API is open while it lasts.